**The fallback drift table in portfolio-rebalance-review**

The portfolio-rebalance-review skill of Anthropic's Claude for Financial Advisors plugin takes sleeve names, targets and bands from the investment policy statement (IPS) or model. Its template table is a fallback for when no such structure is on file. Rows are US Large Cap Equity, US Small/Mid Cap, International Developed, Emerging Markets, Investment Grade Bonds, High Yield / Credit, Alternatives and Cash; columns are Target %, Current %, Drift and $ Over/Under. Cells are never blank or guessed. A missing target or band reads "— pending target from advisor", and Drift and $ Over/Under require both target and current weight.